**How to Onboard a Project with the Firetiger Plugin for Claude Code**

Firetiger is an observability plugin for Claude Code. These steps cover the three of its slash commands that get a project emitting telemetry (traces, logs and metrics) and put agents in place to watch it. The behavior described is what the plugin's marketplace listing states.

**Step 1: Run the guided setup.**

```
/firetiger:setup
```

One guided flow does four things. It auto-detects your stack (Vercel, AWS, GCP, Cloudflare), connects integrations, instruments your code with OpenTelemetry, and creates a monitoring agent. Instrumentation here means the additions to your code that let it produce telemetry.

**Step 2: Use the dedicated command when instrumentation is the task.**

```
/firetiger:instrument
```

This command adds OpenTelemetry instrumentation to a project written in Node.js, Python, Go or Rust. It works from framework-specific templates, and it manages credentials automatically.

**Step 3: Create monitoring agents from goals.**

```
/firetiger:create-agent
```

Describe in plain English what you want watched. The listing offers two sample goals: "monitor API routes for errors and slow responses" and "watch for authentication failures." The agents that result are autonomous and always on, and you can create them for any part of your system.

**How the three relate.** Setup already includes both OpenTelemetry instrumentation and the creation of one monitoring agent. The other two commands each handle one of those jobs separately: `/firetiger:instrument` deals with instrumentation for the four supported languages and runtimes, and `/firetiger:create-agent` builds an agent around a goal that you write.